**`excludedCommands` in the TypeScript Agent SDK**

`excludedCommands` is a `string[]` field of `SandboxSettings`, the type of the `sandbox` option of `query()` in the TypeScript Agent SDK. It lists commands that bypass sandbox restrictions, and it defaults to the empty array `[]`. A command to which an entry applies runs unsandboxed automatically, with no involvement from the model. An entry such as `docker *` is written like this:

```typescript
options: {
  sandbox: { enabled: true, excludedCommands: ['docker *'] }
}
```